**Four prices for the same input token on Claude Mythos 5.1**

With prompt caching, input is written to a cache once and then read back on later requests. An input token on Claude Mythos 5.1 can therefore be billed at one of four rates per million tokens (MTok). Claude Fable 5.1 has the same rates, because Claude Mythos 5.1 is that model offered to verified organizations, identical in specifications and pricing.

| How the token is billed | Price / MTok | Relative to base input |
| :-- | :-- | :-- |
| Base input | $10 | 100% |
| 5-minute cache write | $12.50 | 125% |
| 1-hour cache write | $20 | 200% |
| Cache read | $0.25 | 2.5% |

Both kinds of write cost more than ordinary input, so the saving comes entirely from reads. Take a 200k-token prompt used in ten requests. Sent uncached each time, it costs $2.00 per request, or $20. One 5-minute write ($2.50) followed by nine reads ($0.05 each) totals $2.95. A 1-hour write ($4.00) with nine reads totals $4.45. Both totals assume that all nine later requests are served from the cache.

The 2.5% read rate does not carry over to every Claude model. Claude Fable 5.1, Claude Fable 5.2 and Claude Mythos 5.2 share it. Claude Opus 5.6, Opus 5.5, Sonnet 5.6 and Sonnet 5.5 charge 5% of base input, and other models charge 10%.

Output is priced separately, at $50 / MTok on Claude Mythos 5.1. Its $10 / $50 base price sits above Claude Fable 5.2 ($8 / $40), Claude Opus 5.6 ($4 / $20), Claude Sonnet 5.6 ($2 / $10) and Claude Haiku 5.5 (from $0.10 / $0.50). Batch API requests cost half the base rate for input and for output.